**Claude Fable 5.2 jumps straight into tool calls without a word, then barely talks. Should I rewrite my prompt?**

Check your client first. Claude Fable 5.2 does sometimes write little user-facing text during long runs of tool calls, and it may make its first tool call without saying what it's about to do. Before changing prompts, though, confirm that your client actually receives the updates the model writes. They arrive as `thinking` blocks whose text is empty under the default `thinking.display` value of `"omitted"`, so the silence may be partly on your side.

Then consider how much narration you need. Frequent progress updates matter most in interactive settings, where a person is following along, and that is where prompt or harness changes are most worth trying.